**Q: My agent reads lots of web pages and emails while it works. Is there anything I should put in the system prompt so it doesn't take orders from them?**

Yes. Anthropic's May 2026 article "Best practices for computer and browser use with Claude" recommends treating all web content as untrusted and designing the system prompt around that. The prompt should clearly distinguish the user's instructions from content the agent encounters while carrying out the task. It should also remind the model that text found on web pages, in emails or in application UIs is not from the user and should not be treated as instructions. Anthropic lists this among its practices against prompt injection for any computer use deployment, regardless of classifier use.